**Briefing for Payer Teams: Where the Prior-Auth Skill Gets Its Coverage Policies**

**Who it is for.** The Prior Authorization Review Skill (`plugins/healthcare/skills/prior-auth` in Anthropic's anthropics/healthcare GitHub repository) runs in Claude Code and targets health insurance payers, specifically Medicare Advantage, Commercial and Medicaid MCO organizations. It takes incoming prior authorization requests and validates medical necessity against coverage policies. Its recommendations are drafts that need human review, and final authorization decisions remain the payer's responsibility.

**How policies are found.** The CMS Coverage MCP Connector supplies them through two tools, `cms_search_all(...)` and `cms_lcd_details(...)`. These locate applicable LCDs and NCDs (Medicare coverage policies), pull detailed coverage criteria and check covered codes. During intake, the search uses the service description and the member's state, with `max_results` set to 10:

```python
cms_search_all(
    search_term="[service description]",
    state="[member_state]",
    max_results=10
)
```

**The limitation to know.** The target users include commercial and Medicare Advantage payers, yet the policies are Medicare's. The skill therefore has Claude display this notice after the search:

> "Note: Coverage policies are sourced from Medicare LCDs/NCDs. If this review is for a commercial or Medicare Advantage plan, payer-specific policies may differ."

**If the search finds nothing.** Claude is instructed to warn that a missing policy may mean the service is not typically covered. The wording is "may indicate", which stops short of saying the service is excluded. The reviewer then picks between continuing with a general medical necessity review and aborting the review.